Omitting `--tunnel-id` (and its environment equivalent `TUNNEL_ID`) makes `setup init` create a new MCP tunnel on Claude Platform, where the feature is in research preview. Re-runs are the exception: a tunnel ID already stored in the output is reused. Supplying an ID, which has the form `tnl_...`, attaches the command to that existing tunnel. With `API_URL` and the Workload Identity Federation variables set:

```bash
docker compose run --rm setup init --tunnel-id=tnl_... --output=dir:/path
```